Priya runs IT for a small architecture firm that uses Claude Desktop with Microsoft 365. The partners ask her where to decide what Claude may look at in Outlook, Teams, and SharePoint, and whether it may change anything there. She has been hunting for a separate permissions screen for each app.

For the local Microsoft 365 connector, these decisions live in one place, which is the connector's `managedMcpServers` entry. There an administrator can do three things: change the read scopes (the Microsoft Graph permissions that determine what Claude can read), grant write scopes so that Claude can change content, and block content by sensitivity label. Priya edits that entry to set Claude's reach. Write actions on the remote Microsoft 365 connector are a separate topic, so she first confirms that her firm uses the local one.